The Unreal Meeting SDK environment variables reference is part of the partner-built Zoom plugin in the GitHub repository anthropics/knowledge-work-plugins. It lists six variables for a Zoom Meeting SDK integration in Unreal: `ZOOM_SDK_KEY`, `ZOOM_SDK_SECRET`, `ZOOM_MEETING_NUMBER`, `ZOOM_MEETING_PASSWORD`, `ZOOM_ROLE` and `ZOOM_ZAK`. Each entry states whether the variable is required, what its purpose is and where its value can be found.